`Contents: Read` is the narrower of two permission levels for a fine-grained GitHub Personal Access Token (PAT) used in Claude Managed Agents (beta). A PAT at that level, passed as `authorization_token` on a `github_repository` resource, allows cloning only. The wider level, `Contents: Read and write`, is what pushing changes and creating pull requests require. Generating a pull request additionally depends on access to the GitHub MCP server.